# Reference: triggers in three Managed Agents quickstarts

A trigger is the event that sets work in motion. Three Claude Managed Agents quickstarts in Anthropic's claude-quickstarts repository use a schedule, a product event or a session status webhook.

| Trigger | Quickstart | Result |
|---|---|---|
| Cron expression | `sentry/` | A deployment starts a session |
| Slack event | `slack/` | The handler creates a session |
| `session.status_idled` | `slack/` | The reply is posted |
| `session.status_run_started` | five `self-hosted-sandboxes/` variants | The sandbox starts |

**Schedule.** The `sentry/` triage agent has no host process. Once started, it fetches the last 24 hours of issues from Sentry's hosted MCP server, requests Seer's root-cause analysis where that is available, and produces a user-impact-ranked report. Setup happens inside Claude Code with Sentry's Agent Plugin. A browser OAuth grant is stored in a vault as a refreshable `mcp_oauth` credential, which Anthropic injects on the MCP connection and refreshes, so no token reaches the sandbox.

**Product event and idle webhook.** The `slack/` quickstart answers `@mentions` with a threaded reply over a stateless Bun webhook bridge. It saves the channel and thread in session `metadata` and acks within Slack's 3-second window. The `session.status_idled` webhook then reads the metadata back to post the answer. The bridge uses no database and holds no connection open.

**Run-started webhook.** In `self-hosted-sandboxes/`, five variants use `session.status_run_started` in place of a poller. They run on Cloudflare Containers, a Cloudflare Worker with no container, Daytona, Modal, and Vercel Sandbox. All five share one agent and environment, created with `ant apply .` from `webhook-demo/`.